**Claude Desktop on 3P and credential files on SSH hosts**

Claude Desktop on third-party (3P) does not copy AWS, Azure, or Google credential files to the host of an SSH remote session, a Code session whose Claude Code engine runs on a machine reached over SSH. This is separate from passing the session's inference credential to the remote engine, which Claude Desktop does unless a launcher starts Claude Code there or the credential kind needs a sign-in on the host.